**I can't code and don't have a Claude account yet. Can I still look around the public Explore page?**

Yes, you can browse it at claude.ai/explore without logging in, though as of the December 9, 2026 launch the public page isn't available in the EU or UK. The page shows artifacts, which are things people make by describing them to Claude. If one gives you an idea, choose "Make your own" and describe what you would change. That step requires a Claude account, but it doesn't require any coding.